**The self-hosted Agent Proxy is up. Can I move our existing Claude Code self-hosted runners over to it today and sort out the network rules later?**

Hold off. Existing runners should move onto the self-hosted Agent Proxy (public beta) only at the point when you switch them to the runner egress rule, the rule that sets what runners are allowed to reach.

Use the time before the switch to prepare. Build a runner image that trusts the proxy's certificate authorities, and get the runner settings required behind the proxy ready. Look over the paths around the proxy that sessions still keep, along with the limits on git and GitHub. Before any session sends traffic, also review what Anthropic receives and how you can limit it.